To work out which answer belongs to which listing, Kwame pastes the property number into every prompt and asks Claude to repeat it back. His real estate agency sends these prompts in bulk, and the workaround clutters each description.

The Message Batches API makes the trick unnecessary. Each request gets a `custom_id`, a label that the developer chooses. In the Claude Cookbook's tutorial of October 8, 2024, every individual result carries the `custom_id` of its request (`simple-question`, `image-analysis`, `system-prompt` and `multi-turn` in the example) along with its own result type, such as `succeeded`. Kwame can label each request with the listing number and match on it after the batch has ended. The Python code below uses the SDK's beta namespace and selects the text block, since a message can start with a thinking block.

```python
import anthropic

client = anthropic.Anthropic()
descriptions = {}
for result in client.beta.messages.batches.results(batch_id):
    if result.result.type == "succeeded":
        descriptions[result.custom_id] = next(
            b.text for b in result.result.message.content if b.type == "text"
        )
```